Effort is a generally available Claude developer platform setting that the Building blocks workshop README in `anthropics/cwc-workshops` calls "the dial to reach for before you reach for a different model." The program `05_effort.py` sends one prompt containing five planted mistakes to one model, first at `low` and then at `high`. Participants compare the seconds and output tokens on each header line and check whether `low` missed anything on their run. The suggested edit is to set `LEVELS` to `("medium", "xhigh")`.